A client driving a Claude Managed Agents session can lose events silently: the connection falls, the client reconnects, and new events arrive as if nothing happened, yet whatever the session produced during the outage never shows up. The cause is the transport. Session events travel over server-sent events (SSE), which doesn't replay past events, so a naive reconnect starts at "now".